**`verify-setup.js`**

`verify-setup.js` is a credential check in the Team Chat troubleshooting guide of the partner-built Zoom plugin (anthropics/knowledge-work-plugins). It treats five environment variables as required: `ZOOM_CLIENT_ID`, `ZOOM_CLIENT_SECRET`, `ZOOM_BOT_JID`, `ZOOM_VERIFICATION_TOKEN` and `ZOOM_ACCOUNT_ID`. Each missing variable is reported, and each present one is printed with its first 10 characters.

```javascript
// verify-setup.js
require('dotenv').config();

const required = [
  'ZOOM_CLIENT_ID',
  'ZOOM_CLIENT_SECRET',
  'ZOOM_BOT_JID',
  'ZOOM_VERIFICATION_TOKEN',
  'ZOOM_ACCOUNT_ID'
];

console.log('=== Credential Check ===');
required.forEach(key => {
  const value = process.env[key];
  if (!value) {
    console.error(`❌ Missing: ${key}`);
  } else {
    console.log(`✅ ${key}: ${value.substring(0, 10)}...`);
  }
});
```